Felt Maps is a plugin listed on the Claude marketplace at claude.com/marketplace/plugins/felt-maps. Its tagline reads "Map and analyze your geospatial data." The listing describes Felt as a modern GIS (geographic information system) platform for creating, analyzing and sharing interactive maps, and the page carries an "Add to Claude" link.